**Q: I'm trying to find the toggles for certified queries and live sharing in our Claude admin settings and they're nowhere. Am I looking in the wrong place?**

Certified queries and Live sharing are beta features of Claude Data, and each has its own setting. Go to Organization settings > Artifacts, look at Templates, and you'll find them under Data. If they aren't showing, check whether the Data template is off, because both settings are hidden while it is. Turn Data on and they appear.

Their starting state depends on your plan: both are on by default for Team plans and off by default for Enterprise plans, so an Enterprise admin has to enable each one.